Some OAuth authorization servers need a registered client. A self-hosted Claude Managed Agents server that asks such a server for an agent's access token authenticates as that client with the agent identity signing key, the key that signs agent tokens, so there is no client secret to configure. The value to supply is the OAuth client ID, which goes in the optional `client_id` field of that server's entry under `agent_identity.wag.authorization_servers`.